Some Claude Desktop configuration changes stopped requiring a restart in v20.12914.0 (2026-12-31). A `false` value sent by a configuration server or the Enterprise Admin Console took effect in running apps for `artifactsDesignEnabled` and `artifactsSlidesEnabled`. Adding a workspace folder did too, with three exceptions: a read-only folder, a folder selected by default, or an accompanying change to a setting that needs a restart. Taking a folder away continues to require one. The folder list is `allowedWorkspaceFolders`.